**I'm taking over a customer from a teammate and the thread is long. Is there a quick way to catch up using Conversations & SMS for GoHighLevel in Claude?**

Use the plugin's `summarize-conversation` skill. It summarizes a whole GoHighLevel conversation with a customer and draws on SMS, email, chat and calls, so the summary spans those channels together. The result covers three points: what the customer wants, what was promised and what is still open. The skill's description names catching up on a message thread as one of its uses, which fits a handover like this one. Conversations & SMS for GoHighLevel is a MakeBox plugin on the Claude marketplace.